**Taking over EFS setup from a teammate. She left `ANTHROPIC_API_KEY` set to an Admin key. Good to go?**

No, clear it. The Admin API calls that register encryption keys and save buckets for Enterprise Frontier Safeguards (EFS, beta) on Claude models on Google Cloud can't be made with a Console Admin API key. As an Organization Admin, sign in through the `ant` CLI with admin access and export the resulting token:

```bash
unset ANTHROPIC_API_KEY
ant auth login --profile admin --admin
export ANTHROPIC_AUTH_TOKEN=$(ant auth print-credentials \
  --profile admin --access-token)
```

Expect the token to expire, because it is short-lived. When a call comes back with a 401 error, run the `export` command again to refresh `ANTHROPIC_AUTH_TOKEN`, then retry the call.